**What does a streaming tool runner yield?**

*I'm comfortable with `client.messages.stream`. Adding tools now, in TypeScript. I expect the runner to give me one flat sequence of events. Correct?*

Not quite. The tool runner, a beta helper in the Claude API TypeScript SDK that executes your tools across turns, is read at two levels when you pass `stream: true`. Iterating the runner gives one item per iteration, meaning one message. Iterating that item gives the stream events for it.

```typescript
const runner = client.beta.messages.toolRunner({
  model: "claude-opus-5-6",
  max_tokens: 64000,
  tools: [getWeather], // built with betaZodTool
  messages: [{ role: "user", content: "What's the weather in Paris and London?" }],
  stream: true,
});

for await (const messageStream of runner) {
  for await (const event of messageStream) {
    console.log(event.type);
  }
}
```

Your existing event handling belongs in the inner loop. Also set `eager_input_streaming: true` on each tool; otherwise the API buffers tool-input parameters.